**Design note: shaping prompts for Claude's Excel and PowerPoint skills**

The portfolio example in the Claude Cookbook's financial Skills notebook (Python, model set to `claude-sonnet-5-5`) produces two documents and gives each a prompt whose outline mirrors the file's own structure.

*Division of labor.* Detail belongs in the workbook, which Anthropic's Excel skill (`xlsx`) creates first as the groundwork for the recommendations. The investment committee receives the second document, a deck from the PowerPoint skill (`pptx`) that boils the analysis down to a short visual summary.

*Workbooks are described by sheet and section.* The Excel prompt names each sheet and divides it into numbered sections, each carrying its data. Holdings and a portfolio summary sit on "Portfolio Overview". Sector allocation, key risk metrics and rebalancing recommendations sit on "Sector Analysis & Risk". The last line reads "Apply professional formatting with clear sections and headers."

*Decks are described by slide.* The PowerPoint prompt declares five slides and then lists the title, content and layout of each one. One slide places key metrics in a left column and a bar chart in a right column, and another holds a pie chart of sector weights. A single instruction about overall design, "Use professional investment presentation design.", closes it.

*Visual details are plain sentences.* The Excel prompt requests its formatting and charts in everyday wording rather than in code:

```text
Apply conditional formatting: green for gains, red for losses.
Add a bar chart showing top 5 holdings by value.
Include a pie chart of sector allocation.
```

Each sentence appears within the sheet where the result should go: the first two under the overview sheet, and the third directly after the sector allocation data.